Three review tools in the Baton plugin for Claude Code, `baton_review`, `baton_sift` and `baton_corpus`, use a stored OpenRouter key. Baton offers a guided way for the human to obtain that key and save it for them, and the listing states that the key never enters the conversation during the process. The skill that provides this walkthrough is called `baton-key`.